**We spend a lot of time pitching people who haven't signed with our firm yet. Does the Meeting Prep Agent plugin have anything for drafting the pitch document, and what would be in it?**

It does: the investment-proposal component. This part of the Meeting Prep Agent plugin, listed in the Claude marketplace on claude.com, creates professional investment proposals aimed at prospective clients. A proposal covers the firm's approach, the proposed allocation, the expected outcomes and the fee structure. Pitching new clients is a use that the listing names for it directly.